**Q: There's an old reasoning ritual at the top of our Claude API prompt and nobody dares remove it. How do we find out if it's doing anything?**

Run a two-cell ablation, which is a comparison of two prompt versions that differ only in the suspect block. Cell one is the cleaned opener alone. Cell two is the cleaned opener plus the ritual. Run both on your eval and compare cost and the quality gate you are holding. The test is cheap and settles whether the block is load-bearing, meaning that results depend on it. Read the difference against your noise bar, the size of delta that repeat runs of an unchanged config show must be exceeded. A tie applies only to the metric and scale you tested.